**Need the claim-and-run loop for a webhook handler, copy-paste ready**

*Python SDK, Claude Managed Agents self-hosted worker. Signature check is done. Show me the part that empties the queue.*

Iterate the poller with `async for`, and await `handle_item()` on each work item it yields:

```python
async def run_queued_work() -> None:
    async for work in client.beta.environments.work.poller(
        environment_id=environment_id,
        environment_key=environment_key,
        block_ms=None,
        reclaim_older_than_ms=2000,
        drain=True,
        auto_stop=False,
    ):
        await client.beta.environments.work.worker(workdir="/workspace").handle_item(
            work_id=work.id,
            environment_id=environment_id,
            session_id=work.data.id,
            environment_key=environment_key,
            work_secret=work.secret,
        )
```

`client` is an `anthropic.AsyncAnthropic` authenticated with the environment key. Watch the three values taken from each item: `work.id` is the work ID, `work.data.id` is the session ID, and `work.secret` is the per-session secret that lets the worker mount memory stores. `/workspace` must already exist and be writable. Start this loop when `session.status_run_started` fires. The feature is in beta.